Ferry passengers ask an agent about sailings, fares and pet rules all day. After one wrong departure time, the product owner proposes grading every reply against a checklist, adding a second agent as a verifier, or having the app ask twice and compare.

None of the three suits this kind of agent on Claude Managed Agents (beta). Sessions that hold a conversation or answer a stream of questions or requests, such as Q&A, support or a solver, are driven with plain `user.message`. An outcome, the `user.define_outcome` event that runs an iterate, grade and revise loop against a rubric, is meant for a session whose job is one deliverable. A passenger reply is not one. The guidance rules out an outcome per answer, checker agents and a client re-check loop alike, however much accuracy matters.

A separate session that produces the season's printed timetable would get an outcome.